**I'm new to Zoom Rivet and setting up the chatbot plus Team Chat example. I assumed both clients need a redirect URI configured. Do they?**

Only one of them gets it. In the multi-client example from the Zoom plugin's rivet-sdk skill, the redirect URI lives inside `installerOptions`, and that object is passed to `TeamChatClient` alone. It holds two values: `redirectUri`, read from `RIVET_REDIRECT_URI`, and `stateStore`, read from `RIVET_STATE_STORE_SECRET`. The `ChatbotClient` in the same example is constructed with no `installerOptions` at all.

```javascript
const teamchatClient = new TeamChatClient({
  clientId: process.env.RIVET_CLIENT_ID,
  clientSecret: process.env.RIVET_CLIENT_SECRET,
  webhooksSecretToken: process.env.RIVET_WEBHOOK_SECRET_TOKEN,
  installerOptions: {
    redirectUri: process.env.RIVET_REDIRECT_URI,
    stateStore: process.env.RIVET_STATE_STORE_SECRET,
  },
  port: TEAMCHAT_PORT,
});
```